**Q: I'm new to HR and assumed the final paycheck deadline is the same whether someone quits or gets fired. Is it?**

Often it isn't. The `termination-review` skill in the employment-legal plugin (Anthropic's claude-for-legal repository) says final-pay timing varies widely by state and often depends on whether the employee was terminated or resigned. It directs Claude to research the currently operative rule, including any waiting-time or late-pay penalties.

Accrued paid time off gets similar treatment. The skill has Claude research whether the jurisdiction requires accrued PTO to be paid out, and how that requirement interacts with accrual-cap or use-it-or-lose-it policies. Both answers are researched and cited for the employee's own jurisdiction during each review.